**From stored media to a saved transcript**

Getting a persisted transcript out of an input file or storage prefix takes a fixed order of steps. A Build JWT, the credential for the flow, is generated first. Next comes the choice between fast mode and batch mode, followed by submitting the request. What comes back is either transcript JSON or batch job state, and the last step is persisting the transcript output. The Zoom plugin for Claude gives this sequence as the minimal flow for Zoom AI Services Scribe in its Scribe Transcription Pipeline use case.